The Telegram and Discord channels for Claude Code gate direct messages on a sender allowlist, and they bootstrap that list by pairing. Both are MCP servers that forward chat messages into a Claude Code session. Their implementations show the full pairing flow and live in the `anthropics/claude-plugins-official` GitHub repository, under `external_plugins/telegram` and `external_plugins/discord`. The two are included in the channels research preview, which Team and Enterprise organizations must explicitly enable.